A tutoring app's test harness says the new Claude configuration saves a certain percentage, but the developer's estimate from API billing comes out slightly smaller. He suspects a bug.

The cause may be accounting. An eval harness keeps its own token ledger, which can count cache reads and writes differently from the Claude API, where cached tokens are billed on exact token counts from the cache breakpoints. In one measured migration, the harness ledger showed -43% against the old-model baseline. Re-pricing both arms (old and new configuration) the way the API bills cached tokens gave about -40%.

Either comparison is like-for-like, because both arms share one basis. The developer should check how his ledger prices cache reads and writes before quoting absolute costs, state the billing basis for each configuration, and avoid comparing an arm from one accounting with an arm from the other.